A logistics startup depends on a carrier's API that it cannot change. Each response about a shipment carries far more fields than the question needs, and Oyelaran, the developer, watches those fields crowd the conversation whenever Claude calls the tool.

This is the profile in which Programmatic Tool Calling (PTC) in the Claude API is most beneficial: large, metadata-rich datasets that need filtering, parsing or aggregation, and scenarios where raw tool outputs would otherwise pollute the model's context. PTC has Claude write code that calls the tool from the code execution environment and removes irrelevant content before it reaches the context window. Because the reduction happens in Claude's code, it helps with third-party APIs and tools that a team may not be able to modify directly. The tools should be safe for repeated programmatic execution without human oversight.